`https://zoom.us/oauth/token` is the endpoint that the Zoom plugin's PKCE guide calls with a curl POST to test the token exchange in PKCE (Proof Key for Code Exchange). The request carries an `Authorization: Basic` header with the base64 of `CLIENT_ID:CLIENT_SECRET`, the content type `application/x-www-form-urlencoded`, and four form fields. It should return an `access_token` and a `refresh_token` among other fields. The Zoom plugin is a partner-built plugin in Anthropic's knowledge-work-plugins repository.

```bash
curl -X POST https://zoom.us/oauth/token \
  -H "Authorization: Basic $(echo -n 'CLIENT_ID:CLIENT_SECRET' | base64)" \
  -H "Content-Type: application/x-www-form-urlencoded" \
  -d "grant_type=authorization_code" \
  -d "code=YOUR_AUTH_CODE" \
  -d "redirect_uri=YOUR_REDIRECT_URI" \
  -d "code_verifier=YOUR_CODE_VERIFIER"
```